**Why a negotiated discount does not change a session's cap**

A customer with a negotiated discount still has session spending counted at list price against a Managed Agents budget (beta, Claude API). Because of this, the limit is reached no later than the actual charge would reach it, and possibly earlier. The value being compared is `max_list_cost`, the field in a deployment's `budget` that states the most list cost a session may accrue. It is set in the Create Deployment request, `POST /v1/deployments`.